On his Linux workstation, Chen prefers to keep tool data in a folder he can browse. He maps a directory from his home folder into an MCP testing container, adds a server, and the save fails with `EACCES`.

This comes from ownership. The MCP Inspector image runs as uid `1000`, and a host directory bind-mounted to `/home/node/.mcp-inspector`, instead of a named volume, keeps its host ownership. On Linux there are two fixes. Chen can run the container as his own user:

```bash
docker run --rm -p 127.0.0.1:6274:6274 \
  --user "$(id -u):$(id -g)" \
  -v "$HOME/inspector-data:/home/node/.mcp-inspector" \
  ghcr.io/modelcontextprotocol/inspector
```

Alternatively, he can `chown` the directory to uid `1000`. Persisting that path also means secrets are written to `secrets.json` there, in plaintext unless a key is supplied.